`Unknown query parameter` begins the message of a 400 `invalid_request_error` that the Claude Platform Compliance API returns when a request carries a query parameter the endpoint does not define. Such parameters are rejected, not ignored. The message names the offending parameter, and for a near miss it also suggests the defined name:

```text
Unknown query parameter: 'created_at[gte]'. Did you mean 'created_at.gte'?
```

Near misses include bracket notation written in place of a dot and a missing `[]` suffix.